**Upgrading the advisor model for the hard part of a task**

*My plan: start with `claude-opus-4-8` as advisor, move to `claude-opus-5-6` when things get tricky. The executor stays the same, so history is unaffected, I assume?*

Not if the history holds thinking blocks. Changing the `model` of Claude's advisor tool (beta, Messages API) is an edit to `tools`. So is changing `max_uses`, `max_tokens` or `caching`, or removing the tool. Any such edit invalidates the thinking blocks already in the conversation, and if the executor model runs the prefix check, the request can get a 400 error. To continue anyway, set `thinking.block_binding.prefix_mismatch_behavior` to `"drop_block"` on that request and all later ones, with the `thinking-binding-controls-2026-08-01` beta header. This switch also changes the advice from plaintext to encrypted, so handle both.